A museum educator wants a Linux program to show generated animations in Zoom tours in place of a camera image. Her developer needs to know where frames go and when to send them.

A virtual video source in the Zoom Video SDK implements `IZoomVideoSDKVideoSource`, as described in the Zoom plugin's Video SDK Linux guide in Anthropic's knowledge-work-plugins repository. Setup happens here:

```cpp
virtual void onInitialize(IZoomVideoSDKVideoSender* sender,
                         IVideoSDKVector<VideoSourceCapability>* caps,
                         VideoSourceCapability& suggest) override {
    video_sender_ = sender;  // Store for sending
}
virtual void onUninitialized() override { video_sender_ = nullptr; }
```

`onInitialize` supplies the sender to store, a vector of capabilities and a suggested capability. `onStartSend()` and `onStopSend()` start and stop sending frames, `onPropertyChange` signals a resolution change, and `onUninitialized()` resets the stored sender. The class is assigned to `session_context.externalVideoSource` before joining.